Someone who asks `@Claude` in a Slack channel to make a code change and open a pull request will not see it arrive under their own name. In a channel, Claude Tag uses service accounts of its own instead of the requester's identity, so reviewers looking for that pull request should expect it to come from the Claude GitHub App.